**Q: I practise on my own, so I'm neither in-house counsel nor a firm associate. How does the claude-for-legal chronology skill decide which mode I get, and does it matter much?**

The chronology skill in Anthropic's litigation-legal plugin picks its default from `## Role` in the plugin's CLAUDE.md, and you can override that on any run with a flag. It has two modes: `--matter`, focused on matter history, and `--documents`, focused on production documents. For a role of `solo` or `other`, it defaults to `--matter` but mentions both modes on the first run and lets you pick. Either way you get the same output structure: a timeline, 🔴/🟡/⚪ significance tags, gaps and a statement-of-facts (SoF) variant. The modes differ in their source profile and significance frame.